# Who does what when Claude calls an MCP tool

The Model Context Protocol (MCP) lets a server expose tools, which are functions that a language model can call with the user's approval. The weather server built in the MCP "Build an MCP server" tutorial offers two of them, `get_alerts` and `get_forecast`, and is connected to Claude for Desktop, which acts as the MCP host.

A question travels through six stages before an answer appears:

1. The client sends the question to Claude.
2. Claude analyzes the tools that are available and decides which one, or which ones, to use.
3. The client executes the chosen tools through the MCP server.
4. The results go back to Claude.
5. Claude formulates a response in natural language.
6. The response is displayed to the user.

Stages 2 and 3 belong to different parties. Choosing a tool is Claude's job, and running it is the client's job, carried out by way of the MCP server.

Two questions put this sequence to work in Claude for Desktop: "What's the weather in Sacramento?" and "What are the active weather alerts in Texas?" On either one, the app should call the tools in the `weather` server. The data comes from the US National Weather Service, so only questions about US locations work.

The Texas question may come back with "No active alerts for [STATE]", with the state filled in. That message is a valid result and not an error, because it reports that the state has no current weather alerts. Asking about a different state, or asking again during severe weather, is the way to see actual alerts.